An empty editor window faces the developer of a greenhouse climate-control dashboard. Her Kubernetes nodes can't run gVisor or Kata, the dedicated nodes are labeled and tainted, and she now needs the manifest that tells the cluster how and where to start agent containers.

For self-hosted Claude Managed Agents, that manifest is a RuntimeClass, which selects both the runtime and the nodes for sandbox pods. The full definition for `runc`, the standard container runtime, goes in `runc.yaml`:

```yaml
apiVersion: node.k8s.io/v1
kind: RuntimeClass
metadata:
  name: runc
handler: runc
scheduling:
  nodeSelector:
    cma.anthropic.com/sandbox-node: "true"
  tolerations:
    - key: cma.anthropic.com/sandbox-node
      operator: Equal
      value: "true"
      effect: NoSchedule
```

She creates it with one command:

```bash
kubectl apply -f runc.yaml
```

The `scheduling` block has to stay in the file. If it is removed, sandboxes can run beside her other workloads, and under `runc` agents' commands share the node's kernel.